Costs for a mechanic's parts-lookup assistant have not moved since prompt caching was turned on, and `response.usage.cache_read_input_tokens` reads zero on request after request. The catalog in the system prompt looks unchanged to the developer. Claude API caching is a prefix match, so one changed byte invalidates everything after it without any error. A cause like that is called a silent invalidator, and when repeated identical-prefix requests show zero cache reads, three suspects are worth checking in the Python code:

- A `datetime.now()` timestamp or a UUID placed in the system prompt.
- Catalog data serialized by an unsorted `json.dumps()` call.
- A tool set that varies from one request to the next.

In this assistant, the system prompt opened with a fresh session UUID. The fix is to take it out of the system prompt, resend the same prefix, and look at `cache_read_input_tokens` again.